`anthropic_beta` is the request-body array in which Amazon Bedrock's InvokeModel API looks for Claude beta names. InvokeModel does not read them from a header. Each element of the array holds exactly one beta name, so two betas are written as two strings, as in this fragment of a JSON body:

```json
{
  "anthropic_beta": [
    "thinking-binding-controls-2026-08-01",
    "mid-conversation-tool-changes-2026-07-01"
  ]
}
```